**Q: If our portfolio platform isn't available, does the whole alts-brief run in Claude for Financial Advisors fall over?**

No, one missing source degrades only its own section of the brief. The alts-brief skill pulls the alternative-investments book (Step 1) and the liquid/IPS picture (Step 2, the liquid holdings and the investment policy statement target) in parallel. The two steps read different systems and share no state, so a gap in one does not damage the other.

The skill also tells Claude to say beforehand what it is gathering and why. The purpose is to keep a slow multi-source pull from looking like a silent hang to the advisor.